# Troubleshooting: `httpx2.alias_httpx()` raises `RuntimeError`

**What you see.** An application upgraded to `anthropic` Python SDK 1.x calls `httpx2.alias_httpx()`, and the call fails with `RuntimeError`.

**Background.** SDK 1.x uses `httpx2`, a maintained fork of `httpx`, for HTTP. `alias_httpx()` is an option for applications only: after it runs, `import httpx` yields `httpx2` and `import httpcore` yields `httpcore2` everywhere in the process, which removes the need to edit other `httpx` imports.

**Cause.** `httpx` or `httpcore` was already imported when the call ran. The alias has to come before either one is loaded. This ordering fails:

```python
import httpx
import httpx2

httpx2.alias_httpx()  # RuntimeError: httpx was imported first
```

Any earlier import that pulls in `httpx` or `httpcore` indirectly counts too. A repeated call is not the culprit, because calling the function twice is a no-op.

**Fix for the application.** Make these the very first lines of the entry point:

```python
import httpx2

httpx2.alias_httpx()

import httpx  # now the httpx2 module: httpx.Client is httpx2.Client
```

**Getting the order right under pytest.** With `respx` or `pytest-httpx`, the alias must run before those plugins and the test modules load. Register it as an early plugin:

```python
# tests/_alias_httpx.py
import httpx2

httpx2.alias_httpx()
```

```toml
# pyproject.toml
[tool.pytest.ini_options]
addopts = "-p tests._alias_httpx"
pythonpath = ["."]
```

If `addopts` already has a value, add the `-p` flag to it and keep what is there. Projects configured through `pytest.ini`, `setup.cfg` or `tox.ini` use the equivalent settings in that file.